The Fyxer plugin for Claude takes questions that span both a user's inbox and their meeting notes. According to its marketplace listing, these questions can surface three kinds of material: action items, decisions and key discussions. Fyxer also lets the user pull up the summaries and transcripts of meetings.